**Which text goes in the system message and which goes in the tool? I'm designing an orchestration mode for a Claude agent.**

Anthropic's Claude API example divides the job in two. Mid-conversation system messages stay short on purpose: they flip the mode on or off and point the model at the Workflow tool, the tool that runs parallel subagents. The heavyweight instructions sit in that tool's description. It holds four things: the opt-in rule, the standing consent that applies while the mode is on, granularity guidance for sizing the fan-out, and quality patterns such as a verification wave. If you catch yourself writing policy into a reminder, move it to the description. The reminder half works only on models and platforms that support mid-conversation system messages.